Claude Mythos 5.1 is a restricted-access model with the same capabilities as Claude Fable 5.1, and it shares that model's specifications and pricing. Only organizations verified through Anthropic's verification programs can use it, with the Cyber Verification Program being one such program. There are two ways to request access: apply to the program that covers the intended use case, or contact an Anthropic, AWS, or Google Cloud account team.